**Comparison: screenshot resolution on the Claude 4.6 family and Claude Opus 4.7**

Anthropic's computer and browser use guide of May 13, 2026 covers both the Claude 4.6 family (Opus 4.6, Sonnet 4.6, Haiku 4.5) and Claude Opus 4.7 unless otherwise noted. Image size is one area where the two differ. In both cases, the API internally downscales any image that exceeds either of its two limits.

| | Claude 4.6 family | Claude Opus 4.7 |
|---|---|---|
| Maximum long edge | 1568 pixels | 2576 pixels |
| Maximum total pixels | 1.15 megapixels | 3.75 megapixels |
| Suggested starting point | 1280x720, the general default | 1080p |
| 1920x1080 | Over the pixel limit and silently downscaled | Within budget |
| 1440p | To be avoided | Within budget |
| Native 4K without downscaling | To be avoided | To be avoided |

Anthropic recommends 1280x720 as a safe, practical default for most use cases. That size uses about 80% of the pixel budget (921,600 pixels against 1.15 megapixels), stays well within both limits, and is a standard resolution that models have seen during training. According to Anthropic, it works well for modern web UIs and for legacy desktop applications.

Opus 4.7 supports higher resolution, and for that model Anthropic suggests beginning at 1080p. Its reasons are a meaningful quality lift over 720p and a good balance between token use and performance. The same size is the point at which the 4.6 family runs into trouble, because Anthropic advises avoiding 1920x1080 and above on those models.

These findings rest on Anthropic's internal experimentation, and Anthropic says they may be updated as new models and techniques emerge.